If a call through the Anthropic SDK's `client.beta.messages` (Python spelling) comes back with `stop_reason: "refusal"` and no fallback model was tried, check whether the fallback was ever set up. The SDK's automatic resend is opt-in. It is performed by a built-in request interceptor, the refusal-fallback middleware, and that middleware does nothing until you register it. Even after registration, a streaming request can return a refusal without a resend.